The silent failure mode is the one that, Anthropic's data team says, none of its online validation steps fully catches. An analytics answer is wrong but looks plausible and is used without objection. For its Claude-based analytics agent the team has three mitigations: the provenance footer (source tier, data freshness and owner on each response), explicit human sign-off on anything leadership-bound, and a standing eval for each domain's top KPIs that sanity-checks against the blessed dashboard daily. In June 2026 the team said it had no robust solution yet.